"Commit the eval" is the recommended option that `/claude-api build-eval`, the claude-api skill's eval-building workflow, offers for preserving its result. The commit covers four things: the runner that executes the Claude app, the inputs, the grader that scores outputs, and the artifact directory `.claude/hillclimb/<flow>/`. The `traces/` directories, which hold run transcripts, are left out of it.